**Decision guide: choosing a field from Get Activity Summaries**

The Claude API endpoint `GET /v1/organizations/analytics/summaries` gives Claude Enterprise organizations one summary per day, given an API key with the `read:analytics` scope. Match the question to the field as follows.

**How many people could use Claude Science?** Choose `science_entitled_user_count`. It counts users with a Claude Science seat entitlement, assigned through per-seat RBAC (role-based access control), at the time of the daily snapshot. It sits at the top of the Claude Science funnel and does not depend on the org-level Claude Science toggle. In a response scoped to an RBAC group it is null.

**How many people did use Claude Science?** Pick by window: `science_daily_active_user_count` for the requested day, `science_weekly_active_user_count` for the 7-day rolling window, `science_monthly_active_user_count` for the 30-day rolling window. None of the Claude Science fields appear while the organization's per-product breakdown is not enabled.

**Can monthly figures be placed side by side across products?** Only with the windows labeled. Claude Science and Claude in Office (`science_monthly_active_user_count` and `office_agent_monthly_active_user_count`) look back over 30 days, whereas `claude_tag_monthly_active_user_count` for Claude Tag looks back over 28.

**Is Claude Tag usage a share of assigned seats?** Do not treat it as one. `claude_tag_daily_active_user_count`, `claude_tag_weekly_active_user_count` and `claude_tag_monthly_active_user_count` tally distinct Slack users, whether or not they have linked a Claude account. The totals can exceed both `assigned_seat_count` and `daily_active_user_count`, so dividing by seats can give more than 100 percent. For the percentage of assigned seats with activity on a day, read `daily_adoption_rate`, which is null on group-scoped responses.